**`mcp_servers` and `allowed_tools`**

`mcp_servers` and `allowed_tools` are the two `ClaudeAgentOptions` settings that wire custom tools into a Python Claude Agent SDK agent. The first maps a server name to a bundle of tools. The second lists the tool names. The agent-sdk-workshop guided demo fills them in like this, where `research_server` is its bundle of research tools:

```python
mcp_servers={"research": research_server},
allowed_tools=[
    "mcp__research__search_company_news",
    "mcp__research__get_company_financials",
    "mcp__research__get_recent_press_releases",
    "mcp__research__get_competitive_landscape",
],
```